The owner of a coffee-roasting subscription wants to be at his desk when customers first get the one-step registration offer in Claude, and he asks how fast he could withdraw it if orders break.

Both directions take about 2 hours. With sign-up from your connector, a feature of the Signing in with Claude beta, the signal to watch is the **Sign-up with Claude** column in the connector's row in the Claude Console. Once it reads **Live**, the **Continue with Claude** dialog box reaches users within about 2 hours. The moment the dialog box appears, he should test it by adding the connector from the listing itself.

Withdrawing the offer goes through people: he contacts Anthropic support and asks them to turn the dialog box off. That change needs about 2 hours as well, so a rollback plan should allow for the delay.